An aquarium shop's reorder assistant created two purchase drafts for the same filter pumps. The logs show a connection drop, followed by a catch-up in which the Rust client processed everything the agent had done since the start of the session.

The client talks to Claude Managed Agents (beta). After reopening the event stream, it reads past events with `events.list(&session.id).auto_pager()`, where `events` is `client.beta().sessions().events()`. Reading the history is correct, but the history can include events the client acted on before the drop. The rule for catching up is to deduplicate by event ID. The client records the ID of each event as it handles it, for example in a `std::collections::HashSet`, and passes over any event whose ID is already recorded. Reopening, listing and skipping together form the pattern called lossless stream reconnect.